**Getting web search working before rollout**

Office networks, home networks, and every operating system in use should each get a web search test before Claude Desktop on a third-party provider (3P) goes out to users. The setup being tested depends on the provider. With Amazon Bedrock an admin has to add a search provider and make sure firewall and proxy rules let its host through, since nothing is built in. Microsoft Foundry and Google Cloud offer native search, though Google Cloud keeps it disabled until an organization policy allows it.